**Reading another project's history now needs permission**

Viktor's release-notes agent works in one project folder but also reads the commit history of a neighboring repository. It only looks and never changes anything. After an upgrade, those lookups start going through the permission step.

Version 0.3.325 of the Claude Agent SDK for TypeScript made this change. Read-only git commands go through the permission flow, instead of being auto-approved, when the repository isn't the working directory's, an additional directory's or a trusted one.

The neighboring repository is none of the three, so being read-only no longer earns its commands automatic approval. Viktor can let his app handle these commands in the permission flow. He can also bring the repository into one of the three categories, for example by making it an additional directory of the session.